**Beta headers that lose their purpose on Claude Opus 5.6**

A beta header is a value sent with a request to switch on a feature or behavior that is in beta. Older Messages API code tends to collect them, and four deserve review in a move to Claude Opus 5.6.

The first is the computer use header. Earlier computer use tool versions came with one; on the Claude API, `computer_20251124` was sent with `computer-use-2025-11-24`. On Amazon Bedrock, Claude Opus 5.5 and Claude Sonnet 5.5 accept that tool, while Claude Opus 5.6 rejects it with a 400 error. The header goes away, `computer_toolset_20260801` is declared, and the agent loop is updated.

The second is `fast-mode-2026-02-01`. A request meant to run at standard speed drops this header, if it is sent, together with the `speed` parameter. Claude Managed Agents users remove `speed` from the agent's `model` object.

The third, `output-300k-2026-03-24`, lifts the batch `max_tokens` cap to 300,000 on Claude Opus 5.5, 5, 4.8, 4.7 and 4.6 and on Claude Sonnet 5.5 and 5. It doesn't raise the cap for Claude Opus 5.6, where a batch request above 128,000 fails even with the header. Ask for 128,000 tokens or fewer, or leave a workload that needs longer single-turn output on its current model.

The fourth is `model-context-window-exceeded-2025-08-26`. Lacking it, Claude Opus 4.1 returns a 400 error when input plus `max_tokens` exceeds the context window. Claude Opus 5.6 takes the request as long as the input fits, and a response that fills the window ends with the stop reason `model_context_window_exceeded`. Code that relied on the 400 error must handle that stop reason.